A skill, for `ant apply` (`ant` CLI 1.30.0 or later), is a directory with a `SKILL.md` file at its root. By convention it sits under `skills/`, and the command uploads the directory to the Claude API as one bundle. The frontmatter of `skills/pr-summary/SKILL.md` carries `name` and `description`:

```markdown
---
name: pr-summary
description: Summarize a pull request's changes and risks in the team's review format.
---

# PR summary

List what changed, why, and anything a reviewer should look at closely, in three short sections.
```